A team building a code-review bot already listens to the live feed of each agent session. They copy the same event-name checks into their new notification handler, and the branches for "waiting" and "working" never match.

The cause is naming. In Claude Managed Agents (beta), some session webhook events are named differently from the matching events on the session's event stream. Two examples:

| Event stream | Webhook |
| --- | --- |
| `session.status_idle` | `session.status_idled` |
| `session.status_running` | `session.status_run_started` |

The webhook handler should therefore compare against `session.status_idled` and `session.status_run_started`, while the stream consumer keeps `session.status_idle` and `session.status_running`. The webhook names are also the ones to select for the endpoint's subscription. If the bot shares logic between both paths, a small lookup table can map each pair onto one internal state.